**Q: A colleague says the Trend panel in morning-plant-pulse reads its history off yesterday's dashboard page. Is that how it works, and what does it chart?**

Your colleague is mistaken. The Trend panel of the Operations Command Center, from the morning-plant-pulse skill in Anthropic's Claude for Manufacturing plugin, is drawn from the stored `pulse_days` records and never from a prior page.

Each series is shown over the last 14 and the last 30 production days. OEE (overall equipment effectiveness) is plotted with availability, performance and quality as separate lines. Output against plan gets one series per unit of measure, and different units are never summed together. Downtime minutes count ranked records only.